**An hour is too long for one connection**

Take an application whose requests have to end well before 60 minutes, while the guide it asked Claude for needs more time than that. The turn can be made to pause earlier and continue in a later request with the token it returns. Lowering only the client's limit is the wrong fix, because that limit should stay at or above the server's so the client waits for the response. With Resumable Messages (Claude API beta, `resumption-2026-10-08`), the setting to shorten is the server timeout.